**Account manager's script: what to ask before a customer links their Claude organization**

Use this script before a customer approves your OAuth app for Linked billing, the Claude API beta feature that bills requests to the customer's own Claude organization. The customer approves once. That approval connects their organization to one of your user profiles, the records in your organization that stand for customers. Afterward your back end calls the API as your operator service account and names that profile, so the customer pays. The customer, not you, picks the organization during approval, which is why these questions come first.

**1. "Which of your teams will use our product, and which Claude organization does each one work in?"**

- If they answer "we all share one," prepare a single user profile that covers every team.
- If they answer "each team has its own," prepare one profile for each organization.

**2. "Has anyone at your company already linked that organization to our app?"**

Suppose the marketing team linked the company's shared organization last month, and you now send the support team to approve with a second profile. When support selects that same organization, the approval is refused with `user_profile_already_linked`, because the organization is already tied to another of your profiles. Support belongs under the profile that marketing linked.

**3. Two checks to make internally with engineering.** Find out whether your product keeps a user profile for each individual person, and whether your company resells API access. Either situation changes the profile that you create, so raise it before anyone is sent to the approval page.

Record the answers as a list of organizations with one profile beside each, and hand that list to whoever creates the profiles.